Tomasz, a backend developer, is willing to describe his working habits in an Anthropic research interview. He pauses over one question: could his answers end up shaping future models, or are they only read by researchers?

Under the Supplemental Anthropic Interviewer Privacy Policy, his answers are part of Study Participation Data, meaning the responses, associated survey or study metadata, associated account data and participation metadata that Anthropic collects from research studies, surveys, or interviews. Anthropic may use this data to conduct research and for product and model improvement. The policy's list of purposes also names improving the Services and conducting research "including model training". Tomasz should therefore go into the interview knowing that model training is among the listed purposes for this data, alongside research and product improvement.